After a day with one phone call, one email thread and one site visit, a roofing contractor wants all three recorded in Salesforce. The `crm-autopilot` skill in Anthropic's small-business plugin uses two objects for this.

The call becomes a `Task` with `Subject`, `Description` (the summary, never the transcript), `ActivityDate` (the real date), `Status` = Completed, `TaskSubtype` = Call, `WhoId` (the contact or lead) and `WhatId` (the opportunity). The email is also a `Task` with the same fields, except that `TaskSubtype` = Email.

The site visit, being a meeting, is logged as an `Event`. Its fields are `Subject`, `Description`, `StartDateTime` and `EndDateTime` (the real times), `WhoId` and `WhatId`.